# Comparing How Jira Cloud List Endpoints Return Results

List endpoints in the Jira Cloud REST API do not all page the same way. The comparison below follows the Jira API reference in the jira-api skill of Anthropic's claude-tag-plugins repository.

| Endpoint | Paging | Where results appear |
|---|---|---|
| `GET /rest/api/3/project/search` | Paged | `{values,startAt,maxResults,total,isLast}` |
| `GET /rest/api/3/project/{keyOrId}/versions` | Unpaged | All versions at once |
| `GET /rest/api/3/project/{keyOrId}/version` | Paged | A paged version list |
| Board, sprint and epic endpoints under `/rest/agile/1.0/` | `startAt`/`maxResults` | `.values`, or `.issues` for issue lists |
| Enhanced issue lists under `/rest/software/1.0/` | Token-paginated | Replace the deprecated Agile `GET` issue lists |

The two version paths differ by a single letter. The plural `versions` form returns everything without paging and suits small lists, while the singular `version` form delivers the list in pages.

Project search can be narrowed before paging begins. It takes `query`, `typeKey`, `categoryId`, `orderBy`, `expand` and `status`, with `live`, `archived` and `deleted` as the status values.

On the Agile side, `GET /rest/agile/1.0/board` filters boards by `projectKeyOrId`, by `name` and by `type` (`scrum`, `kanban` or `simple`). A board's sprints come from `GET /rest/agile/1.0/board/{id}/sprint`, filtered by a `state` of `active`, `future` or `closed`. For one board's column mapping, estimation field, swimlanes and filter, the call is `GET /rest/agile/1.0/board/{id}/configuration`.

One caution applies to issue lists. The Agile `GET` endpoints that list issues for a board, backlog, sprint or epic are deprecated, and the token-paginated enhanced equivalents under `/rest/software/1.0/` should be used instead.